# Which Claude Code learning resource fits your need?

Anthropic publishes several resources about working with Claude Code. Pick according to what you are trying to learn.

| What you want | Where to go |
|---|---|
| Step-by-step guides for the core tasks | Common workflows |
| Prompting patterns and project setup | Best practices |
| Real workflows from Anthropic's own teams | "How Anthropic teams use Claude Code" |
| Video walkthroughs | Claude Code in Action |
| Guidance on enterprise adoption | Scaling agentic coding guide |
| Managed settings and policy | Claude Code administration |

**A developer with a task in hand** should open Common workflows for the steps. If the question is how to word requests or set up the project, Best practices is the better match.

**Someone curious how others work**, including people who are not engineers, can read "How Anthropic teams use Claude Code" on the claude.com blog. Engineering, product, design, and data teams at Anthropic are covered there, and legal, marketing, and cybersecurity each have a deep-dive post.

**A person who prefers watching to reading** can take Claude Code in Action, a course on Claude Academy at academy.claude.com. It costs nothing and walks through, on video, the patterns that underlie the Claude Code prompt library, Anthropic's collection of copy-paste prompts.

**A leader planning adoption across a company** wants the Scaling agentic coding guide, a PDF titled "Scaling agentic coding across your organization". It is Anthropic's guide to enterprise adoption.

**Whoever introduces Claude Code to a team** needs the administration material, which handles managed settings and policy.